Sequential workflow orchestration is Pattern 1 in Anthropic's "The Complete Guide to Building Skills for Claude". The guide recommends it when a skill's users need multi-step processes carried out in a specific order. It lists four key techniques for the pattern: explicit step ordering, dependencies between steps, validation at each stage, and rollback instructions for failures. Like the guide's other patterns, it is offered as a common approach rather than a prescriptive template.